**Rewriting a Python Managed Agents service in Go**

Creating, fetching and streaming are the three operations whose method names change when Claude Managed Agents (beta) code moves from Python or TypeScript to Go. Verbs such as `update`, `list` and `archive` only gain a capital letter.

| Python / TypeScript | Go |
| --- | --- |
| `client.beta.sessions.create` | `client.Beta.Sessions.New` |
| `client.beta.agents.retrieve` | `client.Beta.Agents.Get` |
| `client.beta.sessions.events.stream` | `client.Beta.Sessions.Events.StreamEvents` |
| `client.beta.vaults.list` | `client.Beta.Vaults.List` |

The renamed Go methods are `New`, `Get` and `StreamEvents`. Deployments and deployment runs have no documented Go names yet, so those should be confirmed in the SDK repository.